**Multivariate sweep versus isolated lever tests**

A multivariate sweep tests every combination of cost levers, in case two particular levers compound one another. The Claude Cookbook's "Cost Optimization on the Claude API" notebook (August 9, 2026) describes this as the true sweep but does not run it. For simplicity, it evaluates each lever in isolation, adding one change at a time (for example tool search deferral, the code execution tool or context editing) to the same base configuration of Sonnet at medium effort with prompt caching.